Buying guides for a furniture retailer are written one at a time by a small service that calls `claude-haiku-5-5` and picks up any guide that gets cut off. The retailer now wants hundreds of guides at once, so the developer plans to move the same loop to the Message Batches API unchanged.

The loop relies on Resumable Messages, a beta enabled with the header `resumption-2026-10-08`. When a response pauses at `max_tokens` or the server timeout and can be resumed, it carries:

```json
{"type": "available", "token": "..."}
```

That object sits in `stop_details.resumption`. Combining Resumable Messages with the Message Batches API is subject to feature-specific rules, and so is combining it with message threads. The developer should compare the loop against those rules before porting it to either one.

Platform limits also apply: Amazon Bedrock's beta is unavailable in AWS GovCloud, and bedrock-runtime offers it through InvokeModel but not Converse.